A customer's request for a batch of weldments says nothing about freight, and it asks for payment terms the shop does not offer. The account manager wants to avoid a dispute after delivery.

Claude for Manufacturing's quote-build skill requires an explicit assumptions and exclusions list for cases like this. When a commercial term (payment, freight, packaging or liability) was never stated, the skill tells Claude to quote against the plant's standard for that term and name the assumption on the list. The term is never filled in silently. When a stated term clashes with the plant's, it is flagged on the same list.

Here, freight is quoted at the plant's standard and named, and the payment terms are flagged. According to the skill, this list protects the plant when the customer's expectations diverge later, and it is "the section everyone skips."